The verbatim-quote rule of the tabular-review skill, in the corporate-legal plugin of Anthropic's claude-for-legal repository, requires quotes to be character-for-character copies of text in the reviewed document. It covers columns typed `verbatim`, whose value is itself an exact quote. It applies equally to the companion quotes attached to `classify`, `date`, `duration`, `currency`, `number` and `free` cells as evidence for their answers.